**I'm new to FastMCP. Am I correct that under the mcp-builder guide I shouldn't be hand-writing if-statements to check tool arguments?**

Correct. The quality checklist in the Python MCP guide of Anthropic's mcp-builder skill has Pydantic models handle input validation, so that no manual validation is needed. Every tool must take its input through a Pydantic `BaseModel` with `Field()` definitions, and every field needs an explicit type, a description and constraints. Here is the style the guide uses:

```python
class ServiceToolInput(BaseModel):
    param1: str = Field(..., description="First parameter description (e.g., 'user123', 'project-abc')", min_length=1, max_length=100)
    param2: Optional[int] = Field(default=None, description="Optional integer parameter with constraints", ge=0, le=1000)
```

The limits `min_length`, `max_length`, `ge` and `le` are the constraints, and Pydantic does the checking.